The final quiz of AI Fluency for educators, a Claude Academy course, consists of 6 questions. Claude Academy lists its length as about 5 minutes. Learners meet this quiz at the end of the course, where it looks back over the 4D Framework and how it applies to course design, learning objectives, assessments and learning materials.